Oskar, a team lead, set up a script that turns down certain questions an MCP server asks during Claude Code sessions. He wrote an explanation to standard error so colleagues would understand the refusal. A teammate reports that the server's request was refused with no explanation anywhere on screen.

That is the expected behavior of an Elicitation hook, the Claude Code hook that runs when an MCP server requests user input mid-task. When the hook declines, neither the user nor the MCP server sees why. Claude Code doesn't show the hook's stderr, and it doesn't show a `reason` field from the hook's JSON either. The server receives `decline` without the explanation.

Moving the message from stderr into `reason` will not help Oskar. If colleagues need to see a given question and decide for themselves, the hook should print nothing and exit 0 so the dialog appears.